An operator who needs to halt a misbehaving agent might remove an IAM role and expect the work to end. With Claude Managed Agents (beta) on Claude Models on Google Cloud (Anthropic managed), the session keeps running after that change, since a revocation of Google Cloud access has no stopping effect on it. The control that does stop the model response is the `user.interrupt` event.